A firmware team's chat helper runs test suites on worker threads. Its shutdown code sits after the loop, so any exception skips it. Anthropic's Python tutorial for async tools (tools that run in the background) on the Claude Messages API puts cleanup in a `finally` block:

```python
def end_running_calls() -> None:
    unsent = take_finished(0)
    stopped_text = (
        "This tool call was stopped before it finished. Its outcome is unknown."
    )
    for tool_use_id in running:
        unsent.append(
            {
                "type": "tool_result",
                "tool_use_id": tool_use_id,
                "content": f"{packages[tool_use_id]}: {stopped_text}",
                "status": "failed",
            }
        )
    running.clear()
    packages.clear()
    stop.set()
    executor.shutdown(wait=False, cancel_futures=True)
    if unsent:
        add_results(unsent)


try:
    run_loop()
finally:
    end_running_calls()
```

The function first collects finished results with `take_finished(0)`, a wait limit of zero. Each ID left in `running` then gets one failed `tool_result`, labeled with its package name from `packages`. Both collections are cleared, `stop.set()` and the executor shutdown halt the work, and `add_results`, the helper that writes results into `messages`, runs only if `unsent` isn't empty.